A contractor finishing a Flutter app for a chess club's online lessons can enter a call without trouble, but the camera indicator never changes and audio never starts. He wonders which part of the app to inspect first.

In the fast decision tree of the Zoom plugin's Video SDK Flutter preflight runbook, part of the anthropics/knowledge-work-plugins repository on GitHub, stuck media state points to one of two things: a listener binding or ordering issue, or a permission or device problem.

For the first, he can compare his code with the runbook's lifecycle order, in which event listeners are registered during SDK initialization, before the token is fetched and the session is joined. For the second, he can check permissions and the devices in use. The runbook also says to treat device-change events as first-class state transitions.